A Managed Agents session that needs its memory store available as files, mounted at `/mnt/memory/<slug>` and synced back, is covered by the claude-quickstarts demo whose containers carry only a per-session token. That demo is `docker-memory/`, and its worker is `worker.py`, which runs `EnvironmentWorker` from the Python SDK. The other Docker demo passes the environment key into every container and uses the `ant` CLI there, running `ant beta:worker run`; it lives in `docker/`.